**Two conditions for downloading the eligibility list by API**

*Scripting our EFS customer onboarding on Claude Platform on AWS. What must be true before the eligibility list download is an option?*

When you offer Enterprise Frontier Safeguards (EFS) on Claude Platform on AWS, you download the eligibility list with the API from a Claude Platform organization, and that organization has to satisfy two conditions together. It must be approved to offer EFS, and it must have accepted the EFS terms. Approval without accepted terms doesn't meet the requirement, so check both before you point your script at an organization. The rule is identical for companies on Claude Models on Google Cloud (Anthropic managed). If no organization of yours meets both conditions, your Anthropic account team can send you the file.